**Role-based permissions on Claude Enterprise plans**

Role-based permissions are a feature of Claude Enterprise plans. They let an organization decide which features and which connectors a specific team or group of members can access, instead of giving every member the same permissions. They also let the organization delegate specific admin access, such as billing or user management. The setup uses custom roles, which define what is granted, and groups, which collect the members those roles apply to.